What management said is woven into the executive thesis of an S&P Global earnings preview as `<blockquote>` elements, with no separate heading for quotes. Backing for a transcript claim sits in the appendix: the exact sentence in italics, the name of the transcript and its `key_dev_id`. Claims found through Kensho are backed differently, by the key finding, the query that was run and a link to the original source, which every Kensho-sourced claim must have. The earnings-preview-beta skill's report template, in S&P Global's plugin in anthropics/financial-services, states these rules.